**Q: Our team lead wants a readiness checklist before anyone touches the wording of our Claude summarization prompt. What belongs on it?**

Three items, because Anthropic's prompt engineering guidance for Claude takes all of them as given:

1. **Success criteria.** You have a clear definition of what success means for your use case, which here means what a good summary is for your product.
2. **Empirical tests.** You have some ways to test Claude's output against those criteria and see how it actually performs.
3. **A first draft.** You have an existing prompt that you want to improve.

A team that can tick all three boxes is at the point where that guidance starts, and can move on to applying prompting techniques to the draft.